A ferry operator runs two Claude workspaces for its crew-scheduling tools. One sends data to the company's Google Cloud Storage bucket and the other to its Amazon S3 bucket. A developer building a single cleanup dashboard assumes that files leave both buckets in the same way.

Both buckets are customer-owned storage for Enterprise Frontier Safeguards (EFS, in beta), and removal differs by cloud. In Google Cloud Storage, the bucket's own lifecycle rules delete each object of Sealed Safety Data after it is 28 days old, and those rules must not be changed. The Amazon S3 bucket keeps versions, so a delete leaves an old version behind. Its lifecycle rules permanently delete that old version at least 3 days after the delete. The dashboard therefore needs two measures: object age for Google Cloud Storage, and time since the delete for Amazon S3.